`content_delta` is the delta type in Claude Managed Agents event deltas (beta), where Messages API streaming uses `content_block_delta`. The naming is one part of an intentionally different wire format. A previewed `agent.message` receives a single `event_start`, and the only preview events after it are `event_delta` events. Content blocks get no start or stop events, and the previewed event gets no stop event. For these reasons, an accumulator written for the Messages API cannot be reused unchanged.